Skills, in Claude Academy's AI fluency ecosystem of mindsets, skills and access, are someone's ability to complete complex tasks with AI. They show up as task success, meaning how often the task comes out right. The framework has no fixed list of skills for people to work through. What stays fixed is the goal, which is that the task succeeds.